The agent role in the Zoom Cobrowse SDK is held by support staff who view or assist a customer sharing a browser session. Its `role_type` value is 2:

```
role_type=2
```

An agent can be integrated in two ways: through an iframe (CDN), or through npm. The npm route is available only in BYOP mode, short for Bring Your Own PIN. The zoom-cobrowse-sdk skill in the partner-built Zoom plugin documents this role.